**Q: How do I rotate the secret on a Claude Code self-hosted environment after an incident, and will running work survive it?**

Running work gets interrupted. After you've selected **Revoke token** for the suspect session on the **Activity** tab, have an Owner open the environment's **Configuration** tab, create a new secret and revoke the old one. Then roll the new secret out. Anthropic refuses every orchestrator and runner still on the old secret, and that includes on-demand runners launched from its work orders. Your runners exit, which interrupts their sessions. The environment secret is what registers runners and lets them pick up queued sessions. Self-hosted environments are in public beta on Team and Enterprise plans.